**`BASH_MAX_OUTPUT_LENGTH`**

`BASH_MAX_OUTPUT_LENGTH` is an environment variable that lets Claude see further into a failed Bash command's output in Claude Code. Long failure output reaches Claude as a head-and-tail excerpt of roughly 10,000 characters, and this variable sets how many characters at the start of the output that excerpt comes from. The default is 30,000 and the maximum is 150,000. It applies outside cloud sessions, and the `bashOutputMaxChars` setting overrides it if both are set.

```bash
export BASH_MAX_OUTPUT_LENGTH=150000
```